A retailer manages Claude Desktop on third-party (3P) through the Enterprise Admin Console and lets its developers sign in from Claude Code. To freeze plugins in local Code sessions, an administrator deployed Claude Code managed settings with `DISABLE_AUTOUPDATER` set to `1`. Soon she noticed that her console settings no longer applied when developers worked in the terminal or in VS Code.

This is a known effect for that combination: those managed settings make Claude Code in the terminal and in VS Code ignore the console settings on the device.

She has two alternatives. One is to use a Claude Desktop key instead, accepting its side effect: `disableAutoUpdates` set to `true` (also stops the app's updates), `disableNonessentialTelemetry` set to `true` (also stops analytics and nonessential requests), or `userPluginMarketplacesEnabled` set to `false` (also hides unprovisioned marketplaces). The other is to follow the procedure "Keep managed settings beside the console".